**Answers borrowed from the wrong folder**

Lucas develops indie games and keeps an abandoned prototype in the folder next to his current project. Claude Code sometimes opens the old files while looking for examples and brings outdated patterns into new code. He has started zipping the prototype before each session to hide it.

The reads happen because he works in auto mode, the permission mode where a classifier model reviews actions instead of prompting him. By default in auto mode, Claude reads files outside the working directories without a prompt. Files on network paths are the exception to that default.

A setting replaces the zipping habit. Lucas sets `permissions.blockReadsOutsideWorkingDirectories` to `true`, and Claude's file tools then refuse reads outside his working directories. As long as the prototype folder is not one of those directories, the file tools will decline to open it.